`AnthropicInvalidDataException` is the Anthropic C# SDK exception for response data that doesn't match the expected type. Such responses from the Claude API are rare. Under default settings, receiving one doesn't cause the SDK to throw. The exception is raised only if the application directly accesses the property, so code that never reads the property doesn't encounter it.